Suppose a Claude-powered app is too expensive and nothing exists to score its output quality. The first thing to work on is caching, followed by trimming the input. Agent-loop hygiene comes third, then output, then batch, then effort. Only after those six does a change of model come up. That sequence is the no-eval cost-optimization checklist, and it differs deliberately from the order used when an eval is available.